A freelance developer wrote a terminal tool that reads the sign-in pointer from a 401 response header. It works with one customer's server and stalls on another's, which sends no such pointer.

Her tool is a Model Context Protocol (MCP) client, and the MCP specification 2026-07-28 says clients MUST support both ways of finding a server's Protected Resource Metadata, the RFC 9728 document that names its authorization servers. Servers need to implement just one of them, so header-only support is insufficient.

When the parsed `WWW-Authenticate` header contains a `resource_metadata` URL, the client uses that URL. Otherwise it MUST fall back to constructing and requesting well-known URIs in order. For an endpoint at `https://example.com/public/mcp`, that means:

1. `https://example.com/.well-known/oauth-protected-resource/public/mcp`
2. `https://example.com/.well-known/oauth-protected-resource`

The header takes precedence, the endpoint-path form is the first fallback, and the root form is the second.